**Checking the installer's version before a second rollout**

Months ago, a university IT officer put Claude into Word for one faculty through Microsoft Foundry. A second faculty is next, and she intends to reuse whatever tooling is still on her laptop from the first round.

The `claude-for-msft-365-install` plugin, which configures and deploys the Claude for M365 add-in on third-party platforms, should be brought up to date before each deployment. She lists her installed plugins in the shell:

```bash
claude plugin list
```

She compares the version shown there with the latest published version, found in `claude-for-msft-365-install/.claude-plugin/plugin.json` in the `anthropics/financial-services` GitHub repository. If hers is older, she updates it:

```bash
claude plugin update claude-for-msft-365-install@claude-for-financial-services
```

With the plugin current, she opens Claude and runs `/claude-for-msft-365-install:setup` for the new deployment.